**The `execution_identity` parameter of Create Agent**

`execution_identity` is an optional body parameter of Create Agent (`POST /v1/agents`, Claude Managed Agents, beta header value `managed-agents-2026-04-01`). It sets the execution principal, the identity used for runs of the agent. The default is the Anthropic-managed service account, and three forms store it: omitting the parameter, sending null, or sending `{"type": "service_account"}`.

```json
{
  "model": "claude-opus-5-5",
  "name": "Docs helper",
  "execution_identity": {"type": "service_account"}
}
```